Anthropic support, reached through https://support.claude.com/en/articles/9015913-how-to-get-support, is one of two places to get more help with linked cloud accounts on Claude Platform. Your Anthropic account team is the other. Either one can be contacted about trouble in the Verification Portal, such as an AWS account, Google Cloud project, or Azure subscription that won't verify or won't link.